**Q: Can I see what the model is actually given when I run the Agent SDK workshop demo?**

Yes. From the root of Anthropic's Agent SDK workshop repo, add a flag to the guided demo command:

```bash
./workshop demo --show-prompt
```

It dumps the full assembled system context that the Claude Agent SDK built from your config: the prompt, the allowed tools, the sub-agent definitions and the hooks (callbacks the SDK fires on lifecycle events). Run it at each stage of the demo, first with all three toggles in `config.py` off and again after enabling tools, sub-agents and memory. You will see exactly what the model sees and how the context grows with each addition.